**Q: Coming from agent frameworks, I normally expose a tool picker and an editable system prompt in the UI. Does that pattern carry over to a non-promptable product on Claude Platform?**

Leave both controls out. A non-promptable offering relies on limits that the product enforces on what end customers can send or see, and one of the guardrails is that you, the builder, write every instruction yourself. End customers must not be able to change the system prompt, and they must not be able to choose which tools Claude uses. Adding "custom instructions" is excluded too, even as an option.

Set the system prompt and the tool list on your side, and connect only the tools and data that the task needs.